# Six Traffic Patterns and Whether to Pre-Warm the Claude Prompt Cache

Sending a `max_tokens: 0` request to the Claude API writes the prompt cache before a real request needs it. This pre-warm costs a cache write now and buys a shorter time to first token on the next real request. TTL below means the cache entry's time to live, which is 5 minutes for the default cache.

| Workload | Verdict | Reason |
|---|---|---|
| Support chat with a request every minute | Skip | Requests are no more than the TTL apart, so the first one warms the cache and a warm call is a pure extra write. |
| Classifier with a very short prompt | Skip | A prefix that is small or below the cacheable minimum has a negligible cold-write penalty. |
| Assistant whose prefix differs per user or request | Skip | Nothing shared exists to warm. |
| Many prompts warmed in case they are needed | Skip | Each is a ~1.25× write, and the cost can exceed the latency saved. |
| Overnight background job | Skip | No user sees the first-request latency. |
| Tutoring app that opens at a fixed hour with a large shared prompt | Pre-warm | All three conditions below hold. |

A pre-warm needs user-visible first-request latency, a shared prefix large enough that a cold write is noticeably slow, and a moment before traffic in which to send it. Two out of three is not enough.

Repeating the warm call on a timer is a separate decision. It is needed only where gaps in traffic exceed the TTL, because real requests arriving more often than every 5 minutes keep the cache warm unaided. Bursty traffic with long idle stretches has two options: re-warm just under the TTL, or move to `ttl: "1h"` and re-warm less often.